# Choosing a framework for an asset-comps competitive map: a decision guide

The asset-comps workflow in Anthropic's anthropics/life-sciences GitHub repository has a synthesis phase, Phase 3, that turns research findings into a competitive map for one drug, called the subject asset. Before writing, Claude is told to pick one of three organizational frameworks, and the deciding question is how the disease is treated.

**Is it a chronic disease in which treatment escalates?** Gout and RA are the workflow's examples. Organize by line of therapy, in the order 1L → 2L → 3L → Pipeline. This layout shows the treatment ladder and where the subject asset fits on it.

**Is it oncology with biomarkers?** Organize by patient segment, with headings such as EGFR-mutant, ALK-positive or KRAS G12C. The reason given is that competition occurs within segments.

**Is it a rare disease with multiple approaches?** Organize by mechanism class, such as small molecule, mAb or gene therapy, so that different approaches to the same endpoint can be compared.

Whichever framework is chosen, the map must contain the same required parts:

- the bottom line
- the main rivals against the subject asset, as one table
- standard-of-care baseline context, meaning what current treatment achieves
- adjacent targets, meaning different targets with the same clinical outcome
- a temporal projection of the landscape at expected launch
- combination threat analysis
- withdrawn or failed programs, with lessons for the subject asset
- gaps

If no withdrawn or failed programs were found, or there are no gaps, the map says so. A program is described a single time, under the heading where it matters most. Other headings mention it by name and add only the point that belongs there.